A survey of approaches the model never intends to take is one sign that Claude Fable 5 is elaborating beyond the task. Other signs are lengthy root-cause explanations, code comments narrating the following line, and pull request descriptions with heavy structure. These patterns can appear when the model is un-steered, especially with effort set higher. Cataloging them in the prompt works no better than giving Claude Fable 5 one short brevity instruction.